**We want to own every layer of our Claude agent. What does that cost us in work?**

*We have a platform team and strong opinions about orchestration.*

Choose the Messages API. Of the three paths for building with Claude, it gives you the most control, and in exchange your team takes on three jobs:

- writing the agent loop, the cycle that drives the agent's work
- running your own tools
- operating your own infrastructure

The other two paths remove some of that work and some of the control with it. The Claude Agent SDK provides the agent loop and tool execution in a process you operate, and Claude Managed Agents has Anthropic host the loop, tool execution and runtime. A team that wants to design its own orchestration fits the Messages API.